An organization that has Zero Data Retention, the HIPAA configuration or customer-managed encryption keys cannot get Anthropic's pull request agents, which are Code Review, PR Steward and Claude Approvals as offered together in Claude Ship. Eligibility also depends on the plan and the code host: the product is in beta, and it is offered to Claude Team and Enterprise customers using GitHub.